**The service initialization pattern after `ZoomCCItem`**

The service initialization pattern of the Zoom Contact Center iOS SDK continues with five steps once the `ZoomCCItem` has been built, given a channel type and populated. According to the iOS SDK lifecycle reference in the partner-built Zoom plugin (Anthropic's `knowledge-work-plugins` repository), the app gets the service instance and sets its delegate. It calls `initialize(with:)`, and then `login()` where required. Finally it calls `fetchUI` and pushes the view controller that comes back. The three SDK calls, in order, are:

```
initialize(with:)
login()        // where required
fetchUI
```